**Warnings about `-target` while revoking access with Terraform**

Seeing `-target` warnings is normal when you revoke Anthropic's access to an Amazon S3 bucket that Terraform set up for Enterprise Frontier Safeguards (EFS, in beta). The goal is to drop just the roles and their policies so that the data stays. Inspect the plan, and answer `yes` only if each listed resource is an `aws_iam_role` or an `aws_iam_role_policy`. Remember that applying again later creates the roles anew. What you run is the removal command printed in the Terraform file's header, from the folder holding that file, using your setup region and values.